Individual fields remain readable even when a whole Claude API response can't be decoded into its Rust type. On a successful call the ID is the field `message.id`; after a type mismatch it is read as `message.id()?`. The beta Anthropic Rust SDK reports the mismatch as `CallError::Decode`, and the method on that error that exposes the response piece by piece is `unvalidated()`. Inside the `Err(CallError::Decode(error))` match arm:

```rust
eprintln!("{error}");
if let Some(message) = error.unvalidated::<Message>() {
    println!("{}", message.id()?);
}
```